**A new plugin is missing from a live Claude Tag session**

If you add a plugin to a Bundle while a session is already running, that session won't pick it up. Removal has no guaranteed effect there either, since the running session may retain the plugin. The revised list applies to sessions started afterward. This timing governs Update Bundle Plugins in the Claude Tag API, the beta offered only to organizations on Claude Enterprise.